The `x-should-retry` response header determines how to handle a Compliance API 503 with error code `deletion_not_run`, which project and file deletes in the new projects experience return when they could not run. A value of `true` calls for retries with exponential backoff, and the condition can last a while. A value of `false` means stop, because another attempt gets the same response. If the content still has to be deleted, contact your Anthropic representative and supply the `request-id` response header.